A researcher at a university library, Tomás, relies on an agent that keeps notes from one working session to the next. He wonders whether anything checks those stored notes, or adds to them, in the gap after one session ends and before another begins.

For Claude Managed Agents, the process that does this is called dreaming. According to the description of the Code with Claude session "Memory and dreaming for self-learning agents", dreaming "verifies and enriches memory between sessions." That phrase names two jobs, verifying memory and enriching it, and it places the work between sessions. The same description presents dreaming, together with memory, as what turns Claude Managed Agents into self-learning systems. To see how dreaming does this, Tomás can watch the recording linked from the session's page on claude.com.